**How to build a weather tool with the C# tool runner**

The tool runner (beta) in Anthropic's C# SDK executes tools for Claude and handles the request/response cycle. A tool is a `BetaRunnableTool` with three parts: a `Name`, a `Definition`, and a `Run` delegate. The definition is a `BetaTool` carrying `Name`, `Description` and `InputSchema`. The delegate receives `toolUse` and a cancellation token, and finds Claude's arguments in `toolUse.Input`.

```csharp
var client = new AnthropicClient();

var getWeatherTool = new BetaRunnableTool
{
    Name = "get_weather",
    Definition = new BetaTool
    {
        Name = "get_weather",
        Description = "Get the current weather in a given location.",
        InputSchema = new InputSchema
        {
            Properties = new Dictionary<string, JsonElement>
            {
                ["location"] = JsonSerializer.SerializeToElement(new { type = "string" }),
            },
            Required = ["location"],
        },
    },
    Run = async (toolUse, cancellationToken) =>
    {
        try
        {
            return await CallExternalWeatherService(
                toolUse.Input["location"].GetString()!,
                cancellationToken
            );
        }
        catch (HttpRequestException ex)
        {
            // Log here before Claude sees the failure.
            throw new BetaToolError($"Weather service unavailable: {ex.Message}");
        }
    },
};

var runner = client.Beta.Messages.ToolRunner(
    new MessageCreateParams
    {
        Model = Model.ClaudeOpus5_6,
        MaxTokens = 1024,
        Messages = [new BetaUserMessageParam { Content = "What's the weather in San Francisco?" }],
    },
    [getWeatherTool]
);

Console.WriteLine(await runner.RunUntilDoneAsync());
```

`CallExternalWeatherService` stands for your own HTTP call. To start the loop, pass the request parameters and the tool list to `client.Beta.Messages.ToolRunner`, then await `RunUntilDoneAsync()`.

Error handling belongs in the delegate. Throwing `BetaToolError` from the catch block sets the text of the error result that Claude reads, and a log statement placed just before the throw records the failure first.

One limit affects planning: the C# runner builds the `tool_result` block internally and offers no hook to change it. Modifying results before they are appended, such as adding `cache_control` for prompt caching, is not currently supported.